**How long to wait after a 503**

Question: Is every 503 from the External Storage endpoints the same thing? I sleep a fixed interval and retry.

Answer: There are two, with different waits. Both come from Admin API requests for customer-owned storage in Enterprise Frontier Safeguards (beta). A 503 with no `error.details.error_code` means Anthropic couldn't run its bucket check. It comes from the activate request, and for Amazon S3 also from attach. Try again in a few minutes, and tell your Anthropic account team if it keeps happening. A 503 with `error_code` set to `authorization_check_unavailable` means Anthropic's approval couldn't be checked at that moment. Attach, register and activate can each return it. Wait the number of seconds in its `Retry-After` header, then send the same request again.